A property management startup has one maintenance-triage agent on Claude Managed Agents. One building needs different instructions and an extra tool for a single job, so the developer clones the agent, edits the copy, runs it and deletes it afterward.

Session-level overrides replace that routine. When creating the session, the developer passes `agent` with this type:

```
type: "agent_with_overrides"
```

Five parts of the configuration can be replaced this way: the model, the system prompt, the tools, the MCP servers and the skills. For the building in question, that means swapping the system prompt and the tools.

The replacement applies to that one session only. The agent itself is left unchanged, so the startup's other buildings keep getting the usual triage configuration and no temporary copy needs cleaning up. Claude Managed Agents has offered this option since June 30, 2026.